**Moving a channel's sessions to a different place to run**

Relocating Claude's Slack sessions starts with the ID of the destination: `env_` for an environment, `ccpool_` for a self-hosted runner pool. The environment has to be active, since an archived one is rejected with `400`. An ID for something the organization doesn't have brings a `404`, whether it's an environment or a pool, and restricted pools follow rules of their own. The ID goes in `environment_id` (**Environment** in claude.ai), a setting of the Claude Tag API beta for Claude Enterprise.